**Q: So trial subscriptions are listed through `/commerce/subscriptions` as well, right? I assumed it was the endpoint to use for both in the Zoom Commerce API.**

No, trials have their own listing endpoint. `GET /commerce/trials`, operation ID `getAllTrialSubscriptions`, gets the trial subscriptions for a Zoom partner. `GET /commerce/subscriptions` is the separate call described as getting a partner's paid subscriptions. The two requests are:

```
GET https://api.zoom.us/v2/commerce/trials
GET https://api.zoom.us/v2/commerce/subscriptions
```

Both appear under the Subscription tag in `commerce.md`, the Commerce endpoint reference bundled with the partner-built Zoom plugin in the anthropics/knowledge-work-plugins repository. To list trials, call `/commerce/trials`, and to list paid subscriptions, call `/commerce/subscriptions`.